**Every time I ask an AI about my research I get bland, generic replies, and next session I have to explain everything again. Is that just how it is?**

Not necessarily. The Claude Academy course AI Fluency for Scientists (beta) explains that AIs tend to give generic answers unless they have context about your work. Its section "Give AI the context and goals it needs" shows what an AI needs to know to be helpful and how to make that context persist between sessions. Learners finish that section with an AI that already knows their research, their methods and their goals, plus five experiments to try with it.